Consultant Rafael has configured Claude Code for clients on Amazon Bedrock and on Google Cloud's Agent Platform. His newest client runs on Azure, and he has spent ten minutes hunting for the guided, question-by-question setup that he remembers.

He will not find one. Unlike Amazon Bedrock and Google Cloud's Agent Platform, Microsoft Foundry has no interactive setup wizard in Claude Code. The connection is configured with environment variables, which Claude Code reads from the environment.

Rafael supplies Azure credentials (an API key, Microsoft Entra ID, or a bearer token), enables the integration, names the resource, pins the deployed models and starts Claude Code from the project directory:

```bash
export CLAUDE_CODE_USE_FOUNDRY=1
export ANTHROPIC_FOUNDRY_RESOURCE=my-resource
export ANTHROPIC_DEFAULT_SONNET_MODEL='claude-sonnet-5'
claude
```

Here `my-resource` stands for the client's resource name and `claude-sonnet-5` for its Sonnet deployment name. Running `/status` afterward verifies the setup.